**Q: I figured cross-session memory was just one more tool to hand the agent. Why does the Agent SDK workshop demo have a second piece?**

Writing and reading are handled by different mechanisms. The demo, built on the Claude Agent SDK for Python, writes memories with a tool, `save_memory`, so the agent can choose what to remember. It reads them with a hook, a Python callback that fires automatically on an SDK lifecycle event. The `UserPromptSubmit` hook reads the stored memories and injects them into the model's context with no tool call needed.

```python
mcp_servers["memory"] = make_memory_server()
allowed_tools.extend(["mcp__memory__save_memory", "mcp__memory__list_memories"])
hooks = {"UserPromptSubmit": [memory_hook]}
```

`make_memory_server()` and `memory_hook` are the demo's own code. The first two lines supply the write half, and the last supplies the read half.